`delegate_slides` is the tool with which Claude builds several slides at once in Claude for PowerPoint, and it requires a Claude account sign-in. The building is done by slide workers. In the telemetry sent to a custom OpenTelemetry collector, every tool call that the add-in runs or refuses for a worker has its own `agent.tool_execution` span, a child of the `delegate_slides` span. Worker spans have no `tool.accept_decision` attribute. A worker's call never asks for approval, and the single decision covering the workers' edits is recorded on the `delegate_slides` span.